**Why a filtered listing stopped too early**

Mei's nightly report at a recruiting platform says that no profiles are pending, yet a colleague found three by hand. Her script calls the Claude API's beta endpoint `GET /v1/user_profiles` with `enforcement_status[]=pending` and stops as soon as a page contains fewer items than `limit`.

That stopping rule is the bug. When the `enforcement_status[]` filter is set, the service examines a bounded number of profiles per request. A page may therefore hold fewer than `limit` profiles, or none at all, and still carry a `next_page` cursor. A response like this one does not end the listing:

```json
{
  "data": [],
  "next_page": "page_MjAyNS0wNS0xNFQwMDowMDowMFo="
}
```

Mei changes the loop to send that cursor as the `page` query parameter and to stop only when `next_page` is `null`, the one signal that the listing is complete.